`ThinkingConfigEnabled` is the Claude Java SDK class that turns on thinking for older Claude models, those before 4.6. Its `budgetTokens(N)` method sets a thinking budget in tokens, and two limits apply: the value has a minimum of 1024, and it must be smaller than the request's `maxTokens`.

```java
.maxTokens(16000L)
.thinking(ThinkingConfigEnabled.builder().budgetTokens(1024).build())
```